**Q: One project on my Windows machine still uses an older Anthropic Sandbox Runtime (srt). Since I re-ran the install with the newer release, the old one won't start and tells me to re-run the install. Why, and should I?**

The refusal is deliberate. The newer release raised the recorded setup version from 2 to 3 because it keeps write grants on project directories between sessions. Once the install has been re-run at version 3, an older release on the same machine refuses to start its sandbox instead of running commands under a token those kept grants were not made for.

Be careful with its advice: re-running the install with the older release is a downgrade. Before downgrading, run `windows-uninstall` with the newer release, or `srt-win acl forget --all` as each user who ran sandboxed sessions.